**Q: My Python agent script declares no MCP servers, so I assumed its session has none. A colleague says the ones set up on my machine get pulled in anyway. Who's right?**

Your colleague is. In the Claude Agent SDK, MCP (Model Context Protocol) servers configured on the machine or account attach to the session unless you opt out, and their tool definitions enter every request. Setting `strict_mcp_config=True` in `ClaudeAgentOptions` limits the session to the MCP servers that the options themselves declare.

```python
options = ClaudeAgentOptions(
    tools=["Read", "Glob", "Grep"],
    strict_mcp_config=True,
)
```

The Claude Cookbook scheduled repository reviewer sets the flag and declares no servers, so its unattended review sessions run with no MCP servers attached.